The `global` prefix in `global.anthropic.claude-sonnet-5-6`, the Amazon Bedrock ID for Claude Sonnet 5.6, lets AWS route your requests worldwide. Keeping requests within one geography requires that geography's prefix. Claude Sonnet 5.6 might not take the prefix that you use today, so check which prefixes the model takes before you switch to it.